**Same string, opposite verdicts: a comparison table for `anthropic` Python SDK 1.x upgrades**

Text search cannot tell what a word is used for. During an upgrade from `anthropic` 0.x to 1.x, several search terms match both code that needs attention and code that should stay. The table pairs them.

| Search term | Part of the upgrade | Stays unchanged |
|---|---|---|
| `temperature`, `top_p`, `top_k` | a keyword argument (`top_k=`) or quoted dict key (`"top_k"`) that feeds an Anthropic SDK call | a thermostat's `temperature` variable |
| `import httpx`, `from httpx` | a module that may pass `httpx` objects to the SDK, which uses `httpx2` in 1.x | `httpx` calls to other services |
| `Transport`, `ProxiesTypes` | imported from `anthropic`, where they are renamed or removed exports | a class of the same name from another package |
| `output_format` | a raw `output_format={...}` dict | `output_format=Model` given to an SDK helper |

Two more renamed or removed exports, `BetaBase64PDFBlockParam` and `READ_MAX_BYTES`, belong on the same search list as the third row.

The right-hand column is mostly one class of hit, an unrelated use of the same name, and such hits are left alone. The `output_format=Model` cell differs: it is real SDK usage that 1.x keeps as it was.

Hits in the middle column fall into the three remaining classes, and all three get edited. They are SDK call sites, tests (which must remain meaningful afterwards), and docs, README snippets or notebooks within the scope. Assign the class first and make the edit second.